Halfway through a refactor of a wedding-speech drafting site, a Java developer held a wrapper object where Claude's reply used to be. He had added `withRawResponse()` to see HTTP details and now wondered whether getting the speech text meant parsing JSON himself.

It does not. In the Anthropic Java SDK, that wrapper is `HttpResponseFor<Message>`, from the package `com.anthropic.core.http`, and three of its methods cover his needs:

```java
import com.anthropic.core.http.Headers;
import com.anthropic.core.http.HttpResponseFor;
import com.anthropic.models.messages.Message;

HttpResponseFor<Message> raw = client.messages().withRawResponse().create(params);

int status = raw.statusCode();
Headers headers = raw.headers();
Message speech = raw.parse();
```

`statusCode()` returns the HTTP status as an `int`, and `headers()` returns a `Headers` object. `parse()` deserializes the body into the typed `Message`, a step he calls only when the typed reply is still wanted.